Brief steering instructions are enough for most behaviors on Claude Fable 5, because the model's instruction following has improved. A prompt does not have to enumerate each behavior by name. Verbosity is one case: a short request for brevity is as effective as a list of every wordy pattern. Checkpoint behavior in long-running workflows, meaning where the model stops for the user, is another case where listing every situation is unnecessary.